**Exercise: one directory, two Docker Compose projects, one compromised Claude Enterprise MCP tunnel**

*Setup.* You run the tunnel stack with Docker Compose. `docker compose ls -a` reveals a second project, `tunnel-old`, that comes from the same deployment directory. The Owner has not archived the tunnel yet. Write the commands you may run now and those that must wait.

*Where to run them.* Compose commands in the compromise response run in the install's deployment directory unless a step says otherwise. The Helm counterpart of that rule is `values.yaml` and the name `mcp-tunnel`, which an install with another install name replaces with its own.

*Now.* Saving logs comes first, within a limit of 1 minute.

```bash
(umask 077; docker compose logs --timestamps > ~/tunnel-logs.txt)
(umask 077; docker compose -p tunnel-old logs --timestamps > ~/tunnel-logs-old.txt)
```

The `-p <name>` option goes before `logs`, and the second project gets a separate file name.

*After the Owner reports the archive, immediately.*

```bash
docker compose down -t 0
docker compose -p tunnel-old down -t 0
```

*Marking notes.*

- Running `down` before the archive fails the exercise, because an attacker's tunnel client might then be the only client connected.
- Waiting for open calls to finish also fails. The stop commands cut them, and the response accepts that.
- Omitting the `-p tunnel-old` lines leaves the second project uncaptured and running.
- The log files can contain sensitive data and go to a safe system. If the archive notice arrives before the copy is made, stop the stack first and copy next.